**What response format shows a custom block message?**

*LLM gateway, Claude Desktop clients, user over their spend limit. What exactly do I return so they see my text?*

Return HTTP status `402` with an error body in the Messages API format. Set the outer `type` to `error`, set `error.type` to `billing_error`, and put your wording in `error.message`:

```json
{
  "type": "error",
  "error": {
    "type": "billing_error",
    "message": "You reached your monthly spend limit of $500. Ask your manager for an increase."
  }
}
```

Claude Desktop displays the text of `error.message` to the blocked user. Stick with `402` for this, because with `429`, `401`, `403` or `400` the user can see a general error or a card about a different problem.